**Q: What are "Multi Round-Trip Requests" in MCP? Short version, please.**

Multi Round-Trip Requests is the subject of SEP-2322, a Model Context Protocol (MCP) proposal created on 2026-02-03. It specifies a simple way to handle a server-initiated request that arises in the context of a client-initiated request. The typical case is an elicitation request, where the server asks the client for more information, sent in the middle of a tool call. The design handles that exchange without a storage layer shared across server instances and without statefulness in load balancing. SEP-2322 is Final and kept as a historical record, so the current MCP specification holds the authoritative requirements.